**The Threads tab: handling a thread that started wrong**

The **Threads** tab in a Claude Code project is where you open a thread, the session Claude started for one task. If a thread began from a wrong assumption, open it there and pick one of two options: mark it resolved from its menu, or tell it what to do instead. Neither choice cleans up GitHub. The thread's branch, and its pull request if it opened one, remain until you delete them. Projects are in public beta on Pro, Max, Ultra, Team, and Enterprise plans.